Tomás has placed a `managed-settings.json` file on every workstation, with a rule that denies shell commands. After a teammate updates the Claude Desktop policy, local Cowork tasks ignore the file, though it hasn't moved.

He should check the Claude Desktop policy (a configuration profile on macOS, registry values on Windows) for `requireCoworkFullVmSandbox`. Normally Cowork (local mode) runs Claude Code on the member's computer, where Claude Code's managed settings apply. With this key set to `true`, Claude Code runs inside Cowork's virtual machine and doesn't read the computer's managed settings. Every Claude Code managed setting then stops applying to Cowork except `cleanupPeriodDays`, which Claude Desktop reads itself.

Since Tomás relies on those settings for Cowork, he should leave `requireCoworkFullVmSandbox` out of the Claude Desktop policy.